**Q: Competitive-analysis skill, anthropics/financial-services: what does Claude do first in the analysis, and what if my industry is unusual?**

Step 0 comes before anything else in the analysis workflow. Claude is told to identify the 3-5 metrics that the industry actually runs on, then apply those same metrics consistently across every competitor in the deck.

A table in the skill supplies key metrics for five industries: SaaS, payments, marketplaces, retail and logistics. When your industry isn't among them, the instruction is to pick the metrics that investors and operators benchmark on. An unlisted industry therefore still gets a small, fixed set of measures that carries through to each competitor.